**A thread stopped and its error message names a rate limit**

Waiting a minute and then asking the agent to continue is the remedy when a thread in a Claude Managed Agents workflow run (beta) stops with a `session.error` on its own stream whose message names a rate limit. A session that uses async tools is handled another way, because the server retries the affected tool call instead. The cause is a server limit that spans the whole organization: the limit on how much all of its sessions do each minute.